`k12-check-for-understanding`, a skill in Anthropic's anthropics/k12-teacher-skills repository, lists its triggers in its description. It applies to requests to create, write, generate or design a check for understanding, formative check, quick check or exit ticket for a math concept or standard. Implicit signals count too, with "I need to see who got it before I move on." given as the example. The description also sets an order: the skill is to be loaded before any clarifying question about grade, standard or topic is asked.